**Q: What does `compact-2026-09-04` give us, and can we adopt it without benchmarking?**

It's the Claude API's on-demand compaction beta. Under preserved thinking, where editing earlier turns invalidates later thinking blocks, it supplies an append-only form for keep-tail compaction (summary plus recent turns verbatim) and background compaction (summary swapped in later). Benchmark it anyway, as you would any other scheme. Your before number comes from running the unchanged harness on a frozen eval set with `drop_block` enabled, which discards mismatched thinking and shows what the current scheme costs. Put `drop_block` in the eval runner's configuration, never in production code. Then measure the beta version on the same inputs and compare scores, token usage and drop counts.